A veterinary clinic's inventory bot, written in Python on claude-opus-5-6, looks up supplier catalogue entries. The developer has fetched the lookup's output mid-loop and edited it, and now needs the edited version, rather than the original, to enter the conversation.

With the Python SDK's tool runner (beta), which runs tools and maintains message history automatically, the step is `runner.append_messages()`. Give it two arguments: the assistant message for this turn, then the edited tool response.

```python
for message in runner:
    tool_response = None
    if message.stop_reason == "tool_use":
        tool_response = runner.generate_tool_call_response()
    if tool_response is not None:
        # edit tool_response["content"] here
        runner.append_messages(message, tool_response)
```

By default the runner appends tool results itself. Calling `runner.append_messages(message, tool_response)` is what prevents it from auto-appending the original result, so the call follows the edit.